**Can I run the MCP tunnel maintenance commands from my home folder? I'm pretty new to Compose and not sure whether location matters.**

Location matters, so change directories first. The upgrade commands for a Docker Compose deployment of MCP tunnels on Claude Platform (research preview) are run from inside `mcp-tunnel/`, the deployment directory used during install. That applies to both kinds of upgrade work: rotating the tunnel token and renewing the server certificate. The directory holds `docker-compose.yaml` along with `data/`, and the commands use relative paths such as `data/tunnel-token` and `data/tls.crt`. A certificate renewal on an install with programmatic access, for example, starts with the `cd`:

```bash
cd mcp-tunnel
docker compose run --rm setup renew-cert --output=dir:/data
```